The owner of a small knitting-pattern chatbot on Claude Sonnet 5.5 heard that an edited conversation may be rejected or may go through quietly, and she wants to see which happens to a request of hers.

Both outcomes are possible on Claude Sonnet 5.5, Claude Opus 5.5, Claude Fable 5.1, and Claude Haiku 5.5 when a thinking block fails the prefix check, the Claude API's comparison of what precedes the block now with what preceded it originally. A two-step test shows the case:

1. Take a conversation containing a Claude Sonnet 5.5 thinking block, and change or add `system`.
2. Send it to Claude Sonnet 5.5 with the beta header `thinking-binding-controls-2026-08-01`, leaving `prefix_mismatch_behavior` unset.

A 400 error saying `bound to a different conversation` is the error case, and `thinking_mismatch_allowed` entries in `input_transformations` are the no-error case. The answer covers that single request only.